Testers of Mei-Ling's timesheet tool disagree: some save their hours as a file without trouble, while others press the same button and get a `Method not found` error with code `-32601`. The tool is an MCP App, an interactive UI that an MCP server renders in Claude, and it exports through `app.downloadFile` (`@modelcontextprotocol/ext-apps` 1.1.2 or later).

Claude doesn't offer downloads everywhere a view, meaning one rendered instance of the app's UI, can appear. The script has to check each time a view starts, after `app.connect()` resolves. In TypeScript:

```ts
await app.connect();

if (app.getHostCapabilities()?.downloadFile) {
  // show the export control
} else {
  // show text that the user can copy
}
```

If `downloadFile` is set, Mei-Ling shows her export control. If it isn't set, she offers the timesheet another way, such as text that the user can copy.